Small changes to a multi-agent system can alter agent behavior in unpredictable ways, because some behaviors emerge without having been specifically programmed. Agents that communicate with each other frequently also drive up computational cost and system complexity. Together these two problems, hard-to-predict emergent behavior and complex communication, are what Anthropic's "Building Effective AI Agents" guide names as the key challenge facing collaborative systems of peer agents.